"It broke" is all that bug reports from a fantasy-football recap tool ever say. The maintainer would like every failure message to include the number that the server gave for the error, and his current hack cuts digits out of the exception's text.

No string parsing is needed. When a stream in the Claude API Python SDK raises `anthropic.APIStatusError`, the status code of the API error is in the exception's `status_code` attribute. Binding the exception with `as e` makes it readable:

```python
try:
    with client.messages.stream(
        model="claude-opus-5-6",
        max_tokens=64000,
        messages=[{"role": "user", "content": "Recap week seven"}]
    ) as stream:
        for text in stream.text_stream:
            print(text, end="", flush=True)
except anthropic.APIStatusError as e:
    print(f"API error: {e.status_code}")
```

In the fuller pattern for this Claude Opus 5.6 call, the clause comes last, after handlers for `anthropic.APIConnectionError` (lost connection) and `anthropic.RateLimitError` (rate limiting).